**Q: Eval runs aren't free, and I like knowing what I'm signing up for. What will Claude tell me about spend when it uses the single-agent-loop skill?**

Before a paid run, the single-agent-loop skill in Anthropic's single-agent-loop-kit repository has Claude state the run's size (tasks times reps) and give a token estimate from `scripts/estimate.py`, which works from an already measured run. Claude says what the estimate rests on and how far to trust it. After the run, it shows the estimate next to what was used. Tokens are not converted into money unless you supply your prices. Claude also notes that the estimate leaves out its own usage while reading and editing, which the skill cannot measure.